On Claude Sonnet 5.5, turn-scoped reminders should be sent less often than once per tool result. These reminders are `role: "system"` messages with `clear_at: "next_user_message"`, appended after tool results in a Claude Messages API loop and available in beta through the `mid-conversation-system-clear-at-2026-08-21` header. If one follows every tool result, Claude Sonnet 5.5 might ignore it.